Switching your product from `claude-sonnet-5-5` to `claude-opus-5-6` doesn't change the availability status of customer-paid requests on the Claude API. Charging a customer's own Claude organization is in beta for all models, and it's offered through the Messages API (`/v1/messages`), except on requests that use billable code execution. These requests still run in your organization, so your own model access applies to them. The feature is Linked billing, part of Claude Platform OAuth, and its behavior can change during the beta.